**Account-level service integrations with Zoom Phone**

Some Zoom Phone integrations are account-level services that follow a server-to-server (S2S) pattern. One standard `.env` key is tied to that pattern, and its value comes from the credentials of the Server-to-Server OAuth app in Zoom Marketplace. The Zoom plugin for Claude, a partner-built plugin in anthropics/knowledge-work-plugins, lists that key in its Zoom Phone reference as optional and names it `ZOOM_ACCOUNT_ID`.

```
# optional, for S2S patterns
ZOOM_ACCOUNT_ID=
```